Well under an hour is the typical time for re-predicting about thirty selected binder designs, in a single run, with a structure predictor kept back from screening. The estimate is only an order of magnitude: it assumes a first run on one data-centre GPU with 40 GB of memory or more, and it shifts with the tool, build, GPU and lengths involved. It is the timing that the Binder Gauntlet step catalogue (anthropics/life-sciences on GitHub) lists for step 6, the final held-out-predictor pass of its de novo miniprotein binder workflow.